Rafael, a chief operating officer, is budgeting for a project involving the personal data of people in the EU. He asks counsel whether a formal risk study is always needed first, and whether the company must put a dedicated person in a privacy role.

Both depend on conditions, according to the `compliance-check` skill in Anthropic's Legal Productivity Plugin (GitHub repository anthropics/knowledge-work-plugins). Its overview of the GDPR (General Data Protection Regulation) says a data protection impact assessment (DPIA) is required for processing likely to result in high risk to individuals. A Data Protection Officer (DPO) must be appointed where required, and the skill names three cases: a public authority, large-scale processing of special categories, or large-scale systematic monitoring.

Counsel would compare the project with the high-risk test and those three cases. The skill says that it is not legal advice and that requirements should be verified with authoritative sources.